**Giving the agent somewhere to write files**

Lucía teaches a programming bootcamp and is building a demo in which Claude creates a scratch file and counts its lines. She doesn't want those files landing on her laptop, and she wonders where they will go when several students run the demo.

With a managed agent on Claude Platform, an agent loop run by Anthropic, the environment defines the sandbox that the agent runs in. She creates a cloud one with the Python SDK:

```python
import anthropic

client = anthropic.Anthropic()

environment = client.beta.environments.create(
    name="line-counter-env",
    config={
        "type": "cloud",
        "networking": {"type": "limited"},
    },
)
```

Each session, meaning a single run of the agent, gets its own sandbox, and the file is written there. If Lucía starts one session per student, every student's run has a separate sandbox. With `limited` networking, only hosts listed in `allowed_hosts` are reachable; her task needs no network, so she lists none.